**Two specialists, two narrow permissions**

A fintech company has a partnerships developer who looks after its directory listings and a brand designer who maintains the company's design system. Each depends on an Owner to publish changes in Claude.

Custom roles on Claude Enterprise plans offer a separate admin permission for each job. Directory management lets the developer submit and manage directory listings and view observability for listings the organization has published. Claude Design Admin lets the designer publish design systems, set the organization's default design system, and delete design systems.

Both permissions exist only at the Manage level, so there is no read-only version of either, and the designer who can publish can also delete. The Owner sets each permission to "Can manage" on the Permissions tab of a role, assigns the roles to the right groups, and sets both members to "Custom."